**Strange one: the Usage page in Claude for Government shows plenty left in both windows, yet I'm blocked from sending messages. Is the page broken?**

Probably not. The **Usage** page reports your personal limits only, meaning the 5-hour and 7-day windows from your seat tier (the allowance package an administrator assigned to you).

If your seat tier is a self-managed one, your organization also draws from a shared credit balance. When that balance is used up, or when the organization reaches a spend cap set by your tenant administrator, you can't send new messages even though neither window on the page looks full. Let your organization owner know if this is what you're seeing.